Launching an interactive `claude` session and exiting without sending input is not enough to make Claude Code deep links work on a computer. Something has to be sent first, and `/help` counts as well as an ordinary message. Alternatively, open agent view, such as by running `claude agents`, inside a trusted folder. Either step makes Claude Code register its `claude-cli://` handler with the operating system, and this holds on macOS, Linux and Windows.